**The `Cross-matter context:` flag when on**

Setting `Cross-matter context:` to `on` in the practice-level CLAUDE.md of Anthropic's employment-legal plugin (claude-for-legal repository) does not open every matter folder automatically. Under the matter-workspace skill's rules, a skill may read files across matter folders only when the user explicitly asks it to, as in "compare our position on liability caps across the last five vendor matters". Absent such a request, only the active matter, the client engagement currently selected, is loaded.